Some of Hana's written review rules were ignored on a pull request that reorganized her team's API client, while earlier reviews had followed them. She wants to know what was dropped and why.

Code Review, Claude Code's reviewer for GitHub pull requests, reads those rules from `REVIEW.md` files. Her **Claude Code Review** check run says: "they link to a file this pull request modifies, or carry more links than the review checks". That means the review skipped the root `REVIEW.md`, or the number of subdirectory `REVIEW.md` files given in the message.

She should check the skipped file for three causes: more than 64 Markdown links, a malformed link the review can't parse, or a link to a file or folder the pull request changes. When the skipped file is the root `REVIEW.md`, the files it includes need the same check.